The first response `id` of a new Claude message thread is the point to continue from after restarting with a compaction summary. The summary comes from threshold compaction (beta `compact-2026-01-12`) and sits in a `compaction` block. From then on, the client's copy of the conversation begins at the `assistant` message containing that block, and a replay after a 404 error starts there.